After moving his Model Context Protocol (MCP) server away from sessions, Lars wants a machine-readable way to say that the ID returned by `create_basket` is the one `add_item` expects. He remembers reading about a flag for this and cannot find where to set it.

What he remembers is future work, not a feature of SEP-2567 (created 2026-03-11, status Final). The SEP says a follow-up proposal could declare these relationships and gives two examples. One is shared JSON Schema `$defs` referenced across a server's tool input and output schemas. The other is a tool annotation that marks a result field as a handle, meaning a server-minted ID for live state. SEP-2567 includes neither mechanism.

Under SEP-2567, Lars conveys the link by naming `basket_id` consistently and explaining it in tool descriptions. The current MCP specification is the authority on anything added later.